**How to add web search to a Claude API call in Python**

Web search is a server tool on Claude Platform, which means that Anthropic runs it on its own infrastructure. These steps use the Anthropic Python SDK and the model `claude-opus-5`.

**1. Declare the tool.** Give it the type `web_search_20260209` and the name `web_search`.

```python
import anthropic

client = anthropic.Anthropic()

search_response = client.messages.create(
    model="claude-opus-5",
    max_tokens=1024,
    tools=[{"type": "web_search_20260209", "name": "web_search"}],
    messages=[
        {"role": "user", "content": "What is Anthropic's latest model release? Answer in one sentence."}
    ],
)
```

**2. Skip the agent loop.** An agent loop is code that checks `stop_reason`, runs a tool and sends the result back to the model. Server tools need none of it, because the search happens server-side and the result arrives inside this same response.

**3. Read the blocks.** Besides regular `text` blocks, a response that used a server tool holds a `server_tool_use` block for the call, with `name` and `input`, and a tool result block for the output.

```python
for block in search_response.content:
    if block.type == "server_tool_use":
        print(f"Tool call: {block.name} — {block.input}")
    elif block.type == "text":
        print(block.text)
```

With `claude-opus-5`, this prints the tool call and then a one-sentence answer that has the search citations folded in.

**4. Check the answer.** Web search can support production features such as an endpoint that verifies each numeric and regulatory claim in a draft against the live web. Validation on the internet does not make a claim true, however, so always double-check Claude's work.